**Q: I'm reading through the prompts in Anthropic's Clinical Trial Forecast skill. If a condensed report part comes back still too long, it just gets thrown out, right?**

A: No. The `condense_part.md` prompt in the anthropics/life-sciences repository treats excess length differently from rejection. An output that is still over the word ceiling gets another round of condensing, up to three. Rejection applies in four other cases: the output is not shorter than the input, it cuts too much, it drops more than half the figures, or it does not start with a heading. A rejected output is not used, and the report part keeps its current length. The prompt states these conditions to Claude at the start, along with the current word count and the minimum number of words to remove.